The developer of a hiking-trail map editor had a clever idea: freeze the agent while it waits on a second model's opinion, let that opinion arrive, then resume with new instructions. In Claude Managed Agents (beta), the second model is the advisor, and each consultation runs in a separate thread. She sent `user.interrupt` with no thread ID, and the opinion never came.

That is the expected result. A session-level `user.interrupt` during a consultation halts the whole session as usual, meaning every thread including the primary. The advisor thread is terminated and delivers no advice.

If the advice matters, hold the interrupt until the primary thread gets the `agent.thread_message_received` event from `anthropic.advisor`. To drop only the consultation, send `user.interrupt` carrying the advisor thread's `session_thread_id`; the agent then continues its turn after a generic notice.